In an aquarium-maintenance service, the lead agent plans visits. Water-chemistry questions call for something different: another model, a dedicated system prompt, and an MCP server connected to the tank sensors, which the lead does not have. Can the lead simply improvise that helper during a session?

Not with those differences. Claude Managed Agents (beta, header `managed-agents-2026-04-01`) has two kinds of helper. An inline agent is never saved, and it runs with the model, tools, MCP servers and skills of the agent that the session runs, so it would have no sensor connection. A predefined agent brings its own model, system prompt, tools, MCP servers and skills.

The developer therefore creates the chemistry agent first, then lists it on the lead:

```python
multiagent={
    "type": "multiagent_20261001",
    "subagents": {
        "type": "enabled",
        "predefined_agents": [{"type": "agent", "id": chemistry_agent.id}],
    },
}
```

This `multiagent` type cannot be used on Amazon Bedrock.